**Example gotchas section for an Agent Skill**

A gotchas section lists environment-specific facts that defy reasonable assumptions. The Agent Skills example below has three entries: a table with soft deletes, one user ID that goes by three names, and a health endpoint that hides database failures. Each entry states the surprising fact, and two of them also give the fix.

```markdown
## Gotchas

- The `users` table uses soft deletes. Queries must include
  `WHERE deleted_at IS NULL` or results will include deactivated accounts.
- The user ID is `user_id` in the database, `uid` in the auth service,
  and `accountId` in the billing API. All three refer to the same value.
- The `/health` endpoint returns 200 as long as the web server is running,
  even if the database connection is down. Use `/ready` to check full
  service health.
```